**Q: How does the prospect-intake skill in Claude for Financial Advisors decide that a system like Redtail is actually connected?**

It relies on Claude's own tools as the deciding check. A system counts as connected and callable if its tools appear in Claude's tool list, or if they come back from a `ToolSearch` using the system's own name. In sessions that offer `ToolSearch`, a system's tools can be held back until that search loads them, so the skill has Claude search by name for every relevant system whose tools aren't already listed. Where `ToolSearch` isn't offered, nothing is held back and the tool list is complete. The skill also warns Claude not to guess at a tool-name prefix, because real connector tool names use opaque prefixes.